A Java service for a bicycle repair-manual generator gets a 400 error saying no list price is available for the model. It happens only when the job is created with a spending cap, and the main agent's model checks out.

Session budgets in Claude Managed Agents (beta) can track only consumption that the platform can price, so a budgeted create is rejected if any of three places uses a model with no public list price:

* the session's agent;
* any agent in the `predefinedAgents` list of `subagents` or `workflows`;
* the advisor set in the agent's multiagent configuration.

With the first place ruled out, the developer reviews the other two and moves any unpriced entry to a model with a public list price. The list is `predefined_agents` in the API, `predefinedAgents` in Java and PHP, and `PredefinedAgents` in C# and Go.